The next person to modify a Kubernetes install of a Claude Enterprise MCP tunnel will need the chart version and digest of the release it runs, so both are recorded while an upgrade is being applied. Docker Compose raises a different question at that stage, which is whether a lone host must keep serving during the upgrade. If not, the regular way of applying a change is enough. If so, use the no-gap procedure.